# Memory block, config page and setup summary compared

The `onboarding` skill of Claude for Manufacturing, a plugin in Anthropic's anthropics/claude-plugins-official repository, describes a plant's configuration in three outputs that serve different purposes.

| | `## Plant context` block | Config profile page | Setup summary |
|---|---|---|---|
| Form | Memory block | HTML artifact in the house style | Plain-language text |
| Purpose | Authoritative configuration | The plant's own readable record | An account of what is configured |
| Governing file | `reference/config-profile.md` (schema) | `shared/artifact-style.md` (style) | None named |

The memory block is the one the plugin relies on, since every skill finds and reads it by heading match. The config profile page is derived from it. It is a rendering of the block, so it is regenerated and not edited by hand.

The setup summary has a different job. Besides stating what is configured, it says what each live connector gives this particular plant, and it gives one line to each file read in Step 2, the bulk document drop, saying what that file supplied. It also carries one fixed line about requests for quotation (RFQs) and related items: *"Paused RFQs, supplier quotes and dashboard links will be kept on a private Open work page the first time you need one."*

The page and the summary treat commercial rates, such as a labour rate or a margin, in the same way. Each rate appears by its state, the person who gave it and the date. The config profile page never renders a rate value, and the setup summary never states one.